"This change is inferred from the run's events and threads, not from its workflow" is the kind of caveat that accompanies a fix when the plan behind a Claude Managed Agents (beta) run is out of reach. The dynamic workflow is unobtainable if the session is archived, the agent has lost it, the printed phase names disagree with `workflow_run.created`, no run exists, or one is still open. An open run is normally worth waiting for, except when it is paused, its state is unclear, or it could last for hours.